**Claude doesn't pick up my Agent Skill when it should. Where do I look first?**

*The body of `SKILL.md` is thorough, so I expected that to be enough.*

Check the metadata. Claude uses the `name` and `description` of an Agent Skill when determining whether to trigger it for the current task, which makes those two fields particularly critical. At startup only this metadata is pre-loaded, and Claude reads `SKILL.md` once the Skill becomes relevant, so a detailed body doesn't replace clear metadata.

Make sure the two fields clearly cover both points: what the Skill does, and when it should be used. Metadata that names a capability but says nothing about the situations that call for it covers only half.